An office manager tracks equipment loans in a SharePoint list and exports it to a spreadsheet each time she wants Claude's help. Her company uses a third-party (3P) deployment of Claude Desktop, and she asks IT whether Claude can work with the list directly.

The built-in Microsoft 365 connector fits. Claude Desktop v19.9903.0 (2026-12-10) added SharePoint lists and HTML pages to that connector in 3P deployments, where its `scope` setting allows them. By default, Claude asks before it changes or publishes anything, so she gets a question before the loan list is edited.

IT checks that `scope` allows these features. An administrator who wants neither sets `sharepoint_get_lists` to `blocked` in `toolPolicy`. That single entry turns off both SharePoint lists and HTML pages.